Users often don't know the technical shape of their own claims data, so the fraud-detection skill in anthropics/healthcare has Claude keep asking until it can see roughly 100 rows and begin mapping. The first question offers three possibilities for adjudicated claims: a database Claude can connect to, files that can be dropped somewhere, or a named system. Later questions aim at something to sample (a connection string or file path) or at whoever can provide it. The LOAD-CLAIMS guide sums up this rule as "never dead-end."